Someone at an interior-design app checks by hand, every few days, whether Anthropic has sent anything for the team to look into, then pastes the details into a chat channel. The developer would like a script to take over that chore.

The Safety Cases API on Claude Platform fits. It is in beta and belongs to the Compliance API. A Safety Case is a case that Anthropic sends to an organization, and the team has 7 calendar days to notice it, investigate, and respond. Days lost to manual checking come out of that window.

Over HTTP, the app's own tools can list, read, and respond to Safety Cases. In practice the script finds each new Safety Case, reads its flagged messages, and sends the response that the team decides on.